Reconstructing delegated work in a Claude Enterprise cloud session means reading two Compliance API records. The chat's messages show that Claude handed a task to a subagent, what came back, and the files and artifacts that the subagent created or sent. Calls nested deeper, inside a skill or a further subagent that the subagent runs, may be missing altogether. The subagent's other tool calls, including connector and web calls, appear without any subagent marker in the remote session transcript.